To learn what Baltimore City's comprehensive plan says about affordable housing, a user can search within the plan itself and get a citation-ready PDF URL. The same kind of search works inside any of more than 150 published plans, whether comprehensive, small-area, or neighborhood. This is the Community Plans feature of Maryland Community Compass, whose read-only MCP tools for Claude include `search_community_plan_text`, `read_community_plan`, and `list_community_plans`.